`claude_chat_sync_source_deleted` is the Claude Compliance API activity type for a sync source that was disconnected from Claude chats. A sync source is a connection that syncs external content into chats. The activity, listed by `GET /v1/compliance/activities`, identifies the removed source by its tagged ID in `claude_chat_sync_source_id`. It has a `provider` field as well, but for deletion events the value is always `unspecified`, so this activity does not reveal which external provider backed the source.

```json
{
  "type": "claude_chat_sync_source_deleted",
  "provider": "unspecified"
}
```